At a meetup, the developer of a grocery co-op's reordering agent heard a speaker quote one discount for text that Claude has already seen. She jotted the number down and now wants to multiply her Claude API input spend by it.

The feature is prompt caching, and no single figure covers it. A cache read, meaning input billed from the cache, costs a small fraction of base input, but the fraction differs from model to model. The speaker may have been running another model.

A sound estimate starts on the Pricing page, where she looks up the cache-read rate for the exact model her agent calls. She then takes the spend on input that is shared and byte-stable across requests, such as the agent's fixed ordering rules, and reprices it at that rate. Content unique to each request, like today's stock counts, can never cache and stays out of the calculation.